A trainer preparing an onboarding sheet for new graduates needs a complete list of what they can type once the firm's market-data add-on for Claude is installed, and she wants to explain what stands behind each entry.

For the LSEG Financial Analytics Plugin, a partner-built plugin in Anthropic's `anthropics/financial-services` repository, the list has eight slash commands:

```
/analyze-bond-rv
/analyze-fx-carry
/research-equity
/analyze-swap-curve
/analyze-option-vol
/review-fi-portfolio
/macro-rates
/analyze-bond-basis
```

Each command is backed by a corresponding skill that provides deep domain knowledge. The command is what a graduate types to start a workflow, and the skill supplies the subject expertise for it. On her sheet she can show one pairing as an illustration: `/analyze-bond-basis` goes with the `bond-futures-basis` skill, which covers basis calculation, implied repo and delivery options, among other topics.